A routing system that connects across 200+ integrations is one of four parts that a sales automation company built around Claude. The other three are its agent architecture, its orchestration logic and its integrations with CRM (customer relationship management) systems. In this division of labor, the company supplies the architecture and Claude supplies the reasoning inside it. Anthropic's case study describes this arrangement at Attention.